**Scaling `cma-dispatcher` to 0, and its Docker Compose counterpart**

`cma-dispatcher` Deployments start sandboxes when self-hosted Claude Managed Agents runs on Kubernetes, and each is scaled to 0 before a database restore. On Docker Compose, stopping the `sandbox` service does the equivalent job. Scaling the dispatchers down leaves existing pods running, so on Kubernetes any sandbox you suspect needs its own stop. Your own workers and the applications that call the server are also stopped before the restore.